**Which response metadata should my eval runner store for every case? Claude app, plain Python script.**

Record three fields per case: `model`, `usage` and `stop_reason`. Without them, the eval report can't derive cost or flag truncation, meaning you won't see what the run cost or which outputs were cut off.

Before writing the script, check that the flow's entry point (the function, endpoint or script you are evaluating) actually surfaces all three. A streaming proxy or wrapper may not pass them along. In that case, make a small additive change to its final event so that the runner can capture `model`, `usage` and `stop_reason` for each case it runs.